"I had to read to the bottom to learn the keynote room was double-booked," says a conference organizer about the report from her scheduling agent, which runs on Claude Fable 5.2. The first line mentioned "the overlap" with no explanation, and minor details came next.

Anthropic's "Communicating clearly" system prompt text for Claude Fable 5.2 deals with the order of a report:

```text
Put the key points in the first few sentences. Practice progressive disclosure in your sentence order, and do not use undefined references and ideas in line 1 that won't make sense until the reader reaches line 12.
```

Under these instructions, the double booking belongs at the top, stated in full. A later sentence in the same text asks the model to leave out unnecessary details unless the reader asks, while making sure that the message keeps the key context.